A dairy cooperative's developer wants a short-lived process that takes one agent job, tallies the day's milk collections on the co-op's server and quits. Guessing at a name, she types `worker.run_one()`.

That method does not exist on `EnvironmentWorker`, the SDK class that serves self-hosted sandboxes in Claude Managed Agents. Claiming work and servicing it are separate matters. A work item, an entry from Anthropic's work queue, is claimed either by `.run()`, the always-on loop that continues until cancelled, or by the mid-level poller.

The single-item method is `.handle_item()`, spelled `.handleItem()` or `.HandleItem()` depending on the SDK. It services one work item that has already been claimed, and it does no polling, so it cannot fetch a job by itself. Her design therefore needs something else to obtain the item first. One arrangement is `ant beta:worker poll --on-work`, inside whose container `.handle_item()` needs no arguments.